The degenerate-policy check on scoring asks whether an eval's partial credit and penalties make some worthless strategy the best one. In a Claude Platform eval, the clearest example is "do nothing". It comes out on top whenever the penalties for trying and stumbling outweigh the reward for succeeding. Both partial credit and penalties should be reviewed with this in mind.